Tomás is a freelance backend developer who pays for Claude Max and runs Claude Code on client projects. He read that a customer is the "Controller" of its data and Anthropic the "Processor" acting on its behalf, and since his work is paid work, he assumed this described him.

It does not cover his setup. Anthropic sorts products into two groups for privacy purposes. Commercial products include Claude for Work (Team and Enterprise plans) and the Anthropic API. Consumer products include Claude Free, Pro and Max, and an account from one of those plans stays on the consumer side when it uses Claude Code. The explanation of Controller and Processor roles is written for the commercial group only. Because his account is on Max, Tomás should look up the separate consumer explanation in the Anthropic Privacy Center.